After a real-estate analytics firm moved its research agent to a setup where work proceeds in parallel, analysts stopped seeing requests for sign-off. The backend was waiting for the session to report that it had gone idle. In a Claude Managed Agents (beta) session with async tools, that `session.status_idle` event might never come, because the agent's other work can continue while a call waits for confirmation.

The backend should react earlier. As soon as a tool-use event arrives with `evaluated_permission` set to `"ask"`, it shows the request and answers with a `user.tool_confirmation` whose `tool_use_id` is that event's ID. The analysts' screen also shouldn't assume strict ordering: a call that gets allowed can start even though an earlier call is still waiting for its answer.